Preparing an incident cheat sheet, a developer at a laundry pickup service notices that the standard commands don't line up with his setup: he deploys with Kustomize and gave the install its own name, `wash-link`.

The compromise commands for a Claude Enterprise MCP tunnel rest on defaults that hold unless a step says otherwise:

- **Helm:** commands use `values.yaml` and the name `mcp-tunnel`.
- **Docker Compose:** commands run in the install's deployment directory.
- **Another install name:** it replaces `mcp-tunnel` in each of that install's steps and commands.
- **Argo CD or `kubectl apply`, Kustomize included:** the Helm instructions apply wherever the tool has none of its own.

His sheet therefore follows the Helm steps where `kubectl apply` has none, with the name swapped, so the pod check becomes:

```bash
kubectl -n wash-link get pods
```